A team lead notices that her planners check media plans for errors the same way every Monday, and she wonders how to decide which chores are worth handing off.

Ben Vincent, CTO of the media agency Brainlabs, used a simple threshold for the company's Claude rollout: "If you're doing something more than three times, you should try to automate it." CEO Dan Gilbert wanted that rule applied across the whole business, not only the engineering organization. According to Anthropic's case study, the repeatable work at Brainlabs included drafting creative briefs, QA-ing media plans, pulling client reporting and summarizing campaign data. The reasoning was scale: with roughly 1,000 people, each team rebuilding the same things by hand adds up fast. Applied to her team, a plan check done every week passes the three-times mark within a month.